Roughly 2.5M Unicode characters, or about 555k words, is what a million tokens amounts to on Claude's current tokenizer, introduced with Claude Opus 4.7. The older rule of thumb of about 750k words per million tokens applies to models before Opus 4.7 and overstates the room on the current tokenizer. A million tokens is the context window of Claude Mythos 5, a verification-gated model that reads text and images and replies in text only.